Test users of a Linked billing app (Claude Platform OAuth, beta) are charged like any other customer. Anthropic bills a test user's linked organization real money for the requests that you bill to it. A limit applies at link time: while the app isn't live, each person who links must set a monthly spend cap, and the cap must be $50 USD or less.